`ANTHROPIC_CUSTOM_HEADERS` supplies extra headers that Claude Code includes on its gateway model discovery request, the startup query to `/v1/models` that adds gateway models to the `/model` picker. A custom header with a non-empty value is sent in place of a built-in header of the same name, and names are matched case-insensitively. One exception applies with company sign-in: Claude Code drops a custom `Authorization` or `x-api-key` header.